Showing Claude's answer while it is still being generated, and also keeping the complete text afterward, takes one loop in the Anthropic Python SDK. Inside the loop you print each fragment and add it to an accumulator string. The fragments come from `stream.text_stream`, and the stream is opened with `anthropic_client.messages.stream` as a context manager on an `anthropic.Anthropic` client. Here it runs `claude-haiku-5-5` with low effort:

```python
claude_full_response = ""
with anthropic_client.messages.stream(
    model="claude-haiku-5-5",
    max_tokens=1000,
    output_config={"effort": "low"},
    messages=[{"role": "user", "content": "Hello, Claude."}],
) as stream:
    for text in stream.text_stream:
        claude_full_response += text
        print(text, end="", flush=True)
```